**I can't find an auth or headers field in the `mcp_servers` entries of a Claude Managed Agents agent. Am I missing something?**

You aren't, because those entries carry no authentication. Each one declares only `{type, name, url}`.

Credentials live in vaults, a separate resource. Store the credential with the SDK method `client.beta.vaults.credentials.create`, then attach the vault to a session through the session's `vault_ids`. The agent says which MCP server exists and where, and the session supplies access to it.

Before creating the session, check that every MCP server on the agent has a vault credential. A session with a missing credential discovers the gap only mid-run.